Luis manages cloud systems for a university research group. He granted Anthropic access to the group's Google Cloud bucket two minutes ago and is about to register that bucket through Terraform.

He should wait. With the `anthropic_beta_external_storage` resource of the Anthropic Terraform provider, currently in public beta, access to a Google Cloud Storage bucket takes 10 minutes to work after it is granted. The resource represents a bucket in the organization's own cloud account that Anthropic writes inference data to. The delay matters because a create also activates the storage, and activation is when Anthropic checks the bucket. A failed check makes the apply fail and show the failed checks, and the next apply then replaces the storage. The order for Luis is to set up the bucket, grant Anthropic access, let 10 minutes pass, and then run the apply that creates the resource.